The npm install of the QuickDesign CLI takes two commands, the second of which is a one-time bootstrap:

```bash
npm install -g @quickdesign/cli
quickdesign init
```

Together they install the `quickdesign` binary and copy the Claude Code skill into `~/.claude/skills/quickdesign/`. The README calls this route best for standalone CLI users and for scripted or CI use. Node.js 18.17 or later is required, both here and for the alternative Claude Code plugin install. For one-shot use without a global install, `npx -y @quickdesign/cli init` works.